**`could not check the claim's session` with `403 Forbidden`**

This pair of strings in the dispatcher's log points to self-hosted Claude Managed Agents sessions on Kubernetes that appear deleted and still have a volume. The dispatcher writes such lines every 5 minutes, with the ID after `session_id`.

```bash
kubectl -n cma logs deployment/cma-dispatcher --since=6m \
  | grep "could not check the claim's session" | grep "403 Forbidden"
```

For a missing session, retry after 5 minutes. If it is still absent, run `kubectl -n cma get sandboxes -l anthropic.com/session-id=<session-id>`, substituting `sandboxclaims` for `sandboxes` outside GKE. No results means the volume is gone.